Nobody at the museum remembers which version of the agent server sits behind the audio-guide scripting tool. The volunteer who set it up has left, and the new maintainer fears having to step through every version published since.

For self-hosted Claude Managed Agents, the installed release number is in the name of the archive that the deployment was installed from, so finding that `.tar.gz` file answers the first question. If the number is lower than 0.20.0, the deployment should be upgraded.

The second worry can be dropped. Releases in between don't have to be installed, so a server on 0.17.0 moves straight to 0.20.0 without a stop at 0.18.0. This holds for deployments on Kubernetes and for those on Docker Compose.